Someone mapping each piece of Claude Enterprise MCP tunnel data to an encryption key, in an organization with customer-managed encryption keys, can sort it this way. MCP requests and responses go by the key coverage of the sending Claude product, so that product has to be checked. A connector URL, a certificate fingerprint, or the name given to a token is not encrypted with the organization's key. Those three are encrypted with Anthropic's key.